The `build-eval` subcommand, invoked as `/claude-api build-eval`, creates an eval for a project that lacks one. In latency work on a Claude API application, the eval supplies one of two required pieces of evidence: that answer quality held after a change. The other is a measurement showing that the wait fell on the same workload. `/claude-api latency-optimize` offers `build-eval` once when it finds no eval, and on a yes continues with it in the same session.